**On Opus 4.7 I got non-thinking replies just by skipping the parameter. How do I keep that behavior on Claude Opus 5?**

You now have to ask for it. Omitting `thinking` meant no thinking on Opus 4.7 and Opus 4.8, but the same Claude API request on Claude Opus 5 runs adaptive thinking, exactly as if you had sent `{"type": "adaptive"}`. To switch thinking off on Claude Opus 5, add these arguments to your Python `client.messages.create(...)` call:

```python
thinking={"type": "disabled"},
output_config={"effort": "high"},
```

Watch the effort level. Claude Opus 5 accepts `disabled` only at effort `high` or lower, and combining it with `xhigh` or `max` returns a 400.